**Errors from Remove Federation Rule Workspace**

Remove Federation Rule Workspace is the beta Claude API endpoint that disables a workload identity federation rule for a workspace. It can return the error code `sandbox_egress_restricted`, which comes with HTTP status 403. The code is found in the response body as the value of `error.details.error_code`. Beyond this code, the endpoint can also return the general HTTP errors that any method of the Claude API can return.